**Chat capability default (Claude Enterprise custom roles)**

Chat, the capability that gives access to chat on the Claude web, desktop, and mobile apps, is enabled by default for all custom roles on the Claude Enterprise plan. The default also covers roles that were created before the Chat capability was added. To restrict chat for a specific role, toggle Chat off when editing that role under Organization settings > Roles.